**Worked example: a first hour with Claude in a Claude Tag DM**

Priya needs to send a project update by email and has been away from the project's public channel for several days. She opens a direct message (DM) with Claude in Claude Tag.

She begins by finding out what she is working with. The DM is the easiest place to learn what Claude knows and can do, and the method is to ask:

```
What do you know about me, and what sorts of things can you do for my work?
```

```
What can you access from here?
```

Next she catches up. Priya names the project's public channel and asks what was decided while she was out. Claude searches that channel for her, and she posts nothing there. This works for any public channel in the workspace, provided she names it.

One term in the discussion is unfamiliar to her. It is a question she would rather not post in the channel, so she asks it in the DM. She then shapes the update through a few rounds with Claude before anyone else has seen a word of it.

For the meeting date and an earlier email thread, Claude turns to her own tools. In a DM it runs on Priya's Claude account with her connectors, the links to her tools, which let it read her calendar, email, and files.

The last step is sending. Whatever Claude does in Priya's tools happens under her name, so she reads the recipients and the text through before she lets Claude send the email.